**SDK client or `ant` CLI? Two ways to send requests to Claude Models on Google Cloud (Anthropic managed)**

Requests to this offering, where Anthropic runs the Claude API behind your Google Cloud project, can come from an SDK client or from the `ant` command-line tool. Each carries a caveat.

**The SDK client.** `AnthropicGoogleCloud` is in beta. It handles two jobs that you would otherwise do by hand: locating your Google credentials and composing the base URL from your project, location and workspace ID. Choose it when the calls are part of application code. Installation depends on the language, and four of the options are:

| Language | Client | Install |
| --- | --- | --- |
| Python | `AnthropicGoogleCloud` | `pip install -U "anthropic[google_cloud]"` |
| TypeScript | `AnthropicGoogleCloud` | `npm install @anthropic-ai/google-cloud-sdk` |
| C# | `AnthropicGoogleCloudClient` | `dotnet add package Anthropic.GoogleCloud` |
| Rust | `google_cloud::Client` | `cargo add anthropic --features google-cloud`, then `cargo add tokio --features macros,rt-multi-thread` |

Python uses an extra and Rust a crate feature of the main Anthropic package, whereas TypeScript and C# ship packages of their own.

**The `ant` CLI.** It can be used instead of an SDK, and it should be installed or updated to the latest version first. A version that doesn't support this offering skips the `ANTHROPIC_GOOGLE_CLOUD_*` environment variables, which name your project and workspace. One of two things then happens. The request may go to the Claude API under some other credential that you have set up, or it may stop with an authentication error. Because of the first outcome, a successful response from an outdated CLI doesn't show that the request went through Google Cloud.